A translation agency's workflow tool keeps a config file that assigns a Claude model to each job type. The maintainer wants refused jobs retried on another model automatically and needs to know which entries in the file qualify.

On Claude Platform this is server-side fallback, which retries a refused request on another model inside the same API call. It is in beta, with the header `server-side-fallback-2026-07-01`, on the Claude API and on Claude Models on Google Cloud (Anthropic managed).

Ten models support it. Grouped by family, they are:

- Opus: `claude-opus-5-6`, `claude-opus-5-5`, `claude-opus-5`
- Sonnet: `claude-sonnet-5-6`, `claude-sonnet-5-5`
- Fable: `claude-fable-5-2`, `claude-fable-5-1`, `claude-fable-5`
- Mythos: `claude-mythos-5-2`, `claude-mythos-5-1`

The maintainer compares each config entry with these IDs and adds `fallbacks="default"` and the beta header to the jobs whose model appears among them.